**Do we have to track down the Primary Owner to revoke leftover tokens and CAs for our Claude Enterprise MCP tunnel, or will another Owner do?**

Either role works: the revocations after a domain or ID correction are done by an Owner or a Primary Owner. That person opens each tunnel's page from **Organization settings > Tunnels** in claude.ai. On the correct tunnel's page, they revoke the setup tokens you got, under **Setup tokens**. If a wrong tunnel was involved, they go to its page to revoke the tokens your install and added hosts used and, unless another install there shares it, your certificate authority (CA). Tell them which tokens or CA the wrong tunnel's installs still use, since those must stay.